`content_block_start`, `input_json_delta` and `content_block_stop` are the streaming events through which the Claude API delivers a tool call's input: one start event, N delta events, then one stop event. This sequence holds whether or not the tool sets `eager_input_streaming: true`, the option that turns off input buffering. What the option does alter is the timing of the fragments and the guarantee that the input was validated.